**Why RTMS signature validation fails for some Zoom sessions**

Two mistakes cause Zoom RTMS to reject a signature for one product in particular: supplying the OAuth Client ID and Secret, or signing with `meeting_uuid`. The RTMS troubleshooting guide in the partner-built Zoom plugin gives the correct form as `HMAC-SHA256(sdkSecret, "sdkKey,sessionId,streamId")`. Here the SDK Key fills the `clientId` role, the SDK Secret fills the `clientSecret` role, and the identifier is the `session_id` found in the webhook payload, which carries no `meeting_uuid`. These rules apply to Zoom Video SDK sessions.